Claude Models on Google Cloud (Google managed) sits within Google Cloud's Agent Platform, and Google is the company that runs it. It is one of two offerings through which Google Cloud provides Claude. A request to it looks nearly identical to a Messages API request, with two main differences. First, the endpoint URL names the model, so a cURL body omits `model`. Second, a cURL request passes the version as `anthropic_version` in the body rather than as a header.